**Getting answers from your Outlook, OneDrive, SharePoint, or Teams data**

Someone who wants a recap of launch emails or a meeting placed on next Tuesday's calendar can type the request to Claude in plain language. Claude works out which tools the request calls for and fetches the matching content through the Microsoft 365 connector. Typical prompts include "Schedule a 30-minute sync with the design team next Tuesday" and "Find the Q4 strategic planning document in SharePoint." That second prompt works only with a work or school account, as does any request that mentions Teams. With that account type, actions such as scheduling also depend on an admin enabling write tools.